A product manager at a subscription software company has to decide whether a feature earns its keep. To do that she needs to know what it costs to run, and the last time she asked, the analysis took weeks.

Pelanor's FinOps platform, which uses Claude to explain cloud spending, addresses both the delay and the level of detail. According to Anthropic's Pelanor case study, it delivers cost insights in seconds that previously took weeks of analysis. It also enables cost attribution, meaning the assignment of spending to its cause, down to individual customers, features and code changes. Pelanor gets there by mapping relationships between infrastructure costs and business activities, so the product manager could ask Claude in conversation about her feature's spending and then dig further with follow-up questions.